An insurance-quote explainer in Ruby sets a fixed token allowance for Claude's reasoning through `budget_tokens`. It has been running on Sonnet 4.6, and after a move to Opus 4.7 every request fails with a 400.

The newer Claude models use adaptive thinking, requested with `thinking: { type: "adaptive" }` and no budget. This is the form to use on Fable / Mythos 5/5.1/5.2, Opus 4.6+ and Sonnet 4.6+. The status of `budget_tokens` depends on the model:

| Models | `budget_tokens` |
|---|---|
| Fable / Mythos 5/5.1/5.2, Opus 4.7+, Sonnet 5+ | removed; 400 if sent |
| Opus 4.6, Sonnet 4.6 | deprecated |

That explains the sudden failure: the parameter was only deprecated on Sonnet 4.6 and is removed on Opus 4.7. In the Anthropic Ruby SDK, the fix is to replace the whole argument to `client.messages.create`:

```ruby
thinking: { type: "adaptive" }
```